**Under our HIPAA configuration, Claude Code searches the web fine, but Cowork won't, and neither one will open a link I paste. What's going on?**

Two different features are involved. Web search is covered under Anthropic's Business Associate Agreement (BAA) when the HIPAA configuration is applied to a Claude Enterprise organization. In Claude Code (local mode) it's available without any Owner action. In Cowork (local mode) it stays off until an Owner turns on Web search in Organization settings > Capabilities, which is the likely fix for your first problem. Opening a link is web fetch, where Claude retrieves a URL. Web fetch is not available under the HIPAA configuration in either product, and no setting enables it.